A botanical garden plans to upgrade the Claude project that its plant-records staff use. The developer who maintains the monthly breakdown by `department` tag wants to predict what the breakdown will look like afterward.

The upgrade gives the project a second identity: the classic project keeps its `claude_proj_` ID, and a new project gets a `chan_` ID. In Claude usage and cost reports by project tag (beta, header `analytics-usage-cost-2026-08-24`), the outcome depends on whether the upgrade copied the classic project's tags.

If it copied them, usage under both IDs falls under one tag value, until a tag changes on either ID. If it didn't, usage under the `chan_` ID has no tag value for the period before a tag is set on that ID. This filter finds usage with no value:

```
tags[claude_project][department][]=
```

Where tags weren't copied, setting the tag on the `chan_` ID early keeps that untagged period short.